Fast mode prices for Claude, given as input/output per million tokens, cover five models. Claude Fable 5.2 and Claude Mythos 5.2 cost $16/$80. Claude Opus 5.6 and Claude Opus 5.5 cost $8/$40. Claude Opus 5 costs $10/$50, and fast mode is in research preview for that model. Fast mode provides up to 2.5x higher output tokens per second. Prompt caching multipliers and the 1.1x data residency multiplier for US-only inference apply on top of these prices.